**Q: Where am I supposed to keep the version history for a Claude Code slash command? Is there a convention?**

The command-development skill, part of the plugin-dev plugin in Anthropic's anthropics/claude-plugins-official repository, shows it in an HTML comment inside the command's own Markdown file. Its documentation-patterns reference uses seven fields: VERSION, LAST UPDATED, AUTHOR, a dated CHANGELOG, MIGRATION NOTES, DEPRECATION WARNINGS and KNOWN ISSUES. The sample comment, shortened here to its first fields and oldest entry, looks like this:

```markdown
<!--
VERSION: 2.1.0
LAST UPDATED: 2025-01-15
AUTHOR: DevOps Team

CHANGELOG:
  v1.0.0 (2024-12-01):
    - Initial stable release
-->
```

Each changelog entry pairs a version number with a date and lists the changes beneath it, and the full sample puts the newest release first.